**Q: Knowing when a Claude stream has finished, and what it used**

*I stream with the Anthropic Ruby SDK and currently plan to poll a "done" flag of my own before reading usage numbers. Is there something built in?*

There is, so skip the flag. `stream.accumulated_message` waits for the end of the stream and returns the accumulated message, meaning the whole response assembled from the streamed pieces. Final usage lives on that message:

```ruby
stream = client.messages.stream(
  model: :"claude-opus-5-6",
  max_tokens: 64000,
  messages: [{ role: "user", content: "Name three rivers" }]
)

message = stream.accumulated_message
puts message.usage.output_tokens
```

The `puts` line runs only once the Claude API stream has ended, so `output_tokens` is the final figure. If you also want to print text live, run `stream.text.each` before this call, because `stream.text` yields nothing on a consumed stream.